**Resources bundled with the agent-development skill**

The agent-development skill in Anthropic's plugin-dev toolkit for Claude Code plugins includes 2 examples, 3 reference docs and 1 utility script. The examples are agent-creation-prompt, which shows the AI-assisted workflow, and complete-agent-examples, which holds 4 full agents. The reference docs are agent-creation-system-prompt, taken from Claude Code, plus system-prompt-design and triggering-examples. The utility script is `validate-agent.sh`.